When AI agents can see team meeting decisions, they don't propose work that was already deprioritized, Anthropic says. When they can see other teams' product specs, they can point to patterns that worked elsewhere. Their reading speed, far beyond a human's, means they routinely bring up relevant work people would otherwise overlook. Anthropic offers these as the payoff of transparency in its article "Building effective human-agent teams."